`/review` and `/sites` are slash commands supplied by the Tinydot plugin for Claude. Running `/review` goes over a site's content in search of issues and improvements. The `/sites` command produces a list of tinydot sites that gives their URLs and their page counts.